Calling ArchiveMemoryStore has a permanent effect in Claude Managed Agents (beta), because the API offers no unarchive. The operation applies to a memory store, the workspace-scoped container for memory that persists across sessions:

```
POST /v1/memory_stores/{memory_store_id}/archive
```

After the call:

- Writes to the store are blocked.
- New sessions cannot attach the store.
- API reads still work.
- API deletes still work.
- Redaction through the API still works.